Ravi, a copywriter, has paid for Claude Pro with his work email for a year. His agency now wants personal accounts like his moved into its company account.

The agency uses centralized management, in beta on Enterprise plans, so a parent owner or admin starts a domain claim from the parent organization console at admin.claude.com instead of from a child organization's settings. The admin chooses one child organization for accounts to migrate to. The claim covers every Free, Pro, Max, and Ultra account on the domains verified at that point.

Ravi then chooses Bring what you can or Start fresh. His personal account closes either way, and not everything can move. To bring his data, he needs a seat in the child organization that the admin chose.